# How to describe a customer with `external_user_details`

When you register a customer through the Claude API's beta Create User Profile endpoint (`POST /v1/user_profiles`), the optional `external_user_details` object carries what your platform states about that customer. It has seven fields, and none is required: `account_status`, `country`, `email_hash`, `entity_type`, `name_hash`, `onboarded_at` and `reference_id`.

**1. Check your beta header.** The legacy headers `user-profiles-2026-03-24` and `user-profiles-2026-08-18` do not accept this object. Both take a top-level `external_id` in its place, and `user-profiles-2026-08-18` also takes `external_user_onboarded_at`.

**2. Classify the entity.** Pick one of `individual`, `business`, `non_profit` or `government` for `entity_type`.

**3. Report the account's state.** Set `account_status` to `active`, `suspended` or `blocked`. The value describes the account the customer holds on your platform.

**4. Give the customer's country.** Send the country of the entity, as your platform determines it, and not the country of your platform. The format is an ISO 3166-1 alpha-2 code in upper case, such as `US`. The API checks only that the value is two uppercase ASCII letters, so choosing the right code is your job.

**5. Compute any hashes yourself.** `email_hash` is a hash of the entity's email address and `name_hash` is a hash of its name. Each may be 1 to 255 characters long. Anthropic prescribes no hash function and handles both values as opaque strings.

A request body for an individual in Germany could look like this:

```json
{
  "external_user_details": {
    "entity_type": "individual",
    "account_status": "active",
    "country": "DE",
    "email_hash": "7c1e9a40b2",
    "name_hash": "e35f0d8816"
  }
}
```

This body leaves out `onboarded_at` and `reference_id`, which is valid because each field may be omitted.